An antiques dealer's research assistant occasionally hands back an unfinished answer marked `stop_reason: "pause_turn"`. The developer needs Claude to pick the turn up again and wonders what text to send.

On a Claude API message thread (beta), which keeps the conversation on the server, the answer is no text at all. Continue from the paused response's `id` with an empty list:

```python
resumed = client.beta.messages.create(
    model="claude-opus-5-6",
    max_tokens=1024,
    messages=[],
    thread={"type": "continue", "previous_message_id": paused.id},
    betas=["message-threads-2026-08-12"],
)
```

While the turn is paused, the API rejects a new `user` message, so hold the dealer's next question until the turn finishes. A 404 on this call means replaying everything, paused response included, in a new create request. Requests that enable Resumable Messages, also in beta, follow different steps after a `max_tokens`, `server_timeout` or `pause_turn` stop.